**A field called `deathYear` is ambiguous for people who are still alive. In the Claude Java SDK, can the explanation travel inside the structured outputs schema?**

It can. The SDK reads Jackson Databind annotations when it derives the JSON schema from your class. `@JsonPropertyDescription` adds a description to a single field or getter method, and `@JsonClassDescription` adds one to the class as a whole.

```java
import com.fasterxml.jackson.annotation.JsonClassDescription;
import com.fasterxml.jackson.annotation.JsonPropertyDescription;

@JsonClassDescription("An author and their life span")
static class Person {
    public String name;

    @JsonPropertyDescription("The year the person died, or 'present' if the person is living.")
    public String deathYear;
}
```

The property description states what belongs in `deathYear` for a living person, and the class description explains what a `Person` object stands for. Unannotated members such as `name` still appear in the schema, because `public` fields are included by default.